`cold-start-interview` is a skill in the ip-legal (IP Counsel) plugin, which lives in Anthropic's GitHub repository anthropics/claude-for-legal. The skill interviews a lawyer about their intellectual property practice and writes the answers into a practice profile, the plugin's configuration document. Its description says to use it on first install when that profile is missing or still contains placeholders, and adds: "This is the ONLY skill that should run on a fresh install."